**What a `fallback` block means in a Resumable Messages turn**

Resumable Messages is a beta feature of the Claude API, enabled with the `resumption-2026-10-08` beta header. When Claude refuses partway through a turn, a second model can sometimes take that turn over. A content block of type `fallback` marks the handover inside the `assistant` message.

Two routes lead to such a block. In the first, the refusal's `stop_details.resumption` has the type `available_on_other_model`, and the application retries with the resumption token on another model, ending `messages` in all the complete blocks of the turn. The response then opens with a `fallback` block. In the second, the request uses server-side fallback, and the refusing model's complete blocks stay in `content`. One set of rules for fallback blocks governs both routes.

The central rule concerns visibility. Text from the refused output reaches the second model only when a tool result comes after that text. Text with no tool result behind it is hidden from the new model, which starts that text again after the `fallback` block.

Consider a turn in which the first model wrote a short plan, called a tool, got the result, wrote a complete text block holding the opening of a report, and then refused. The plan is followed by a tool result, so the model that takes over can read it. The opening of the report is not, so the new model begins the report afresh. The turn now contains two copies: an earlier one ahead of the `fallback` block and a new one behind it.